One design system and a modern user interface for all FreshTrak applications is the aim of design work at Mid-Ohio Food Collective. There are two inputs: requirements collected in customer interviews, and Figma designs supplied by the team's UI partners. Mark Mollenkopf, who directs software engineering there, credited the conversion from Figma to a design system with speeding up work on the team's new application. Anthropic's case study names the product used to combine the inputs as Claude Design.